The default effort level in a Claude Enterprise organization is the effort that new conversations on the organization default model start at. An admin sets it in the effort level dropdown under Default model, in Organization settings > Models, and clicks "Save changes." The choices are "Use Anthropic's recommended default effort," which updates automatically when recommendations change, or a specific level from the list. Available levels differ by model, and some models don't support effort level settings at all.